**Q: My guess is Bain just switched Claude on for everyone and let people figure it out. Is that how it went?**

No. Bain & Company's Claude rollout paired access with enablement and governance. Employees received onboarding materials, trainings, and webinars, along with expert support. The firm also tracked user experience and feedback through ongoing surveys. According to the August 25, 2026 announcement of Bain's partnership with Anthropic, that structure, rather than access alone, is what Bain points to when it advises clients on their own deployments.